**How do I restart the self-hosted Agent Proxy after an update, and will my runners notice?**

On the proxy's VM, restart it with systemd:

```bash
sudo systemctl restart agent-proxy
```

The restart is the moment when the proxy moves to the version that the updated Claude Code pins. Runners can be affected in two ways. One that starts while the restart is in progress can fail to register and exit. And if the proxy stays down for longer than a runner's lease, that runner can exit and interrupt its sessions.

Afterward, check that the proxy's `/readyz` endpoint at `http://127.0.0.1:8081/readyz` returns `200` within about 30 seconds.